While cleaning up old application logs at a travel agency, Priya finds long identifiers mixed together with no labels. She wants to pick out the ones that belong to bulk jobs her predecessor submitted to Claude, so that she can match each log line to a job.

Those jobs went through the Message Batches API, Claude Platform's way of processing large volumes of Messages requests asynchronously. In the output of the Claude Cookbook's Python tutorial from October 8, 2024, a batch ID begins with `msgbatch_`, as in `msgbatch_011FAkvqkL8pEskdyS3xdmNW`, and the batch object has `type='message_batch'`. Priya can filter her logs by the prefix. Where she has a batch object from the Python SDK's beta namespace, the `type` field identifies it too.

```python
batch_ids = [i for i in logged_ids if i.startswith("msgbatch_")]

batch = client.beta.messages.batches.retrieve(batch_id)  # client = anthropic.Anthropic()
print(batch.type)  # message_batch
```